**Same script, two subsidiaries, one blank column**

"It works for the parent company," wrote the developer at a holding group. Her script inventories files uploaded to claude.ai, with a column for each file's Microsoft classification. For one subsidiary's Claude Enterprise organization the column is empty on every row, and she has spent an afternoon searching the admin settings for the cause.

There is no setting to find. Microsoft Purview sensitivity labels in the Compliance API are in beta for Claude Enterprise organizations, and nothing has to be turned on. Some organizations don't get them, such as those on a HIPAA-ready Enterprise plan or those with zero data retention.

For an organization that doesn't get labels, `purview_sensitivity_labels` is absent or `null`, meaning Anthropic recorded no answer. Check the subsidiary's plan and retention arrangement. Other causes of an empty field exist too, including uploads from before labels were on.